**The MCP client's role with resources**

The MCP client is the bridge between an application and a Model Context Protocol (MCP) server. Once resources, meaning data exposed for direct inclusion in prompts, have been defined on the server, the client needs a way to request and use them. It handles the communication with the server and the parsing of the data that comes back, so the rest of the application can work with the result.